A Claude Managed Agents session that is already running cannot gain a memory store later. Memory stores (public beta) hold small text documents that outlast a single session, and the choice of which ones a session uses has to be made up front, in the `resources[]` array of the create request (`client.beta.sessions.create` in the Python SDK). The restriction comes from `sessions.resources.add()`, where `memory_store` is not an accepted resource type.